**Q: How do I stop Claude Tag from chiming in on our Slack group DM unless it's tagged?**

Ask it, then confirm. At the top level of the group DM (a Slack direct message among several people), mention Claude with a request like this:

```text
@Claude only reply here when someone mentions you.
```

Claude posts a card in the thread under your message with **Confirm** and **Cancel** buttons. Select **Confirm** within 30 minutes. The change applies to everyone in the group DM.

Whoever confirms needs a connected Claude account in your organization and can't be a Slack guest. Claude can't make the change if an admin set **Channel member edits** to **Block** for the workspace or organization, or if a guest is present and Claude runs there with channel-only access.